An auditor is looking at one blockchain transaction in which several tokens moved between addresses, and she needs to explain to a colleague with no crypto background what actually took place. All she has is the transaction hash.

The `tres-tx-story` skill in the TRES Finance plugin, the official TRES Finance plugin for Claude Code, analyzes a blockchain transaction by hash. It produces two outputs. One is an animated SVG flow diagram showing all asset movements in the transaction. The other is a plain-language explanation of what happened. The auditor supplies the hash, then uses the diagram to trace where each asset went and the written explanation to brief her colleague.